**I keep web search switched off in Claude because I assumed Research was its own separate thing. Will Research still run?**

It won't. Web search must be turned on for Research to function, so turning on Research alone is not enough. Research is the feature in which Claude works agentically through multiple searches that build on each other and then delivers a cited answer. Turn web search on, enable Research from the "+" button on the bottom left of the chat interface, and then ask your question. Research also requires a paid plan (Pro, Max, Team, or Enterprise) on the web, Claude Desktop, or Claude Mobile.